**Pull request: point the support-bot eval at the shipping code path (Claude API)**

**Problem**

Our eval runner built its own request to the Claude API. A re-implemented call like that silently measures a different setup from the one customers use, so the scores described the runner's copy of the bot.

**Changes**

1. *Real entry point.* The duplicated request code is deleted. The runner now calls the function through which the application handles production traffic.
2. *Config diff.* I compared the eval's configuration with what ships on five items:

| Item | Finding |
|---|---|
| System prompt | Eval copy was out of date |
| Tool definitions | One tool missing from the eval |
| Model version | Same |
| Sampling parameters | Differed from production |
| Scaffolding | Same |

3. *Served-model assertion.* A smoke case (one quick trial request) reads `model` from the response, and the runner then asserts that value on every call. The only tolerated difference from the requested model is documented alias-to-snapshot resolution, where an alias resolves to a specific snapshot. Any other mismatch, such as a provider fallback or a capacity reroute, fails the attempt loudly.
4. *Versioning.* The case set and the grader (the function that turns an output into a score) are now versioned together. Dependencies are pinned and the environment is specified, so a run can be reproduced later.

**Note for reviewers**

This branch also carries a small grader fix. Scores from before and after a grader change are not comparable, so please do not set the new numbers beside the ones on last month's dashboard. I will re-run the baseline under the new grader version after the merge and use that as the reference.